The Rippit plugin, which gives Claude a data platform and is listed on the Claude marketplace, includes seven tools for tables and data. It provides two further tools as well, `get_report_guide` and `ping`. The seven table and data tools are named as follows:

```
list_data_sources
upload_csv
read_table
describe_table
describe_column
aggregate_table
pivot_table
```